Message threads and prompt caching each remove a different piece of work from a Claude API conversation. Prompt caching lets the model skip re-reading the prefix, the unchanged opening part of the prompt. A message thread acts on the client's side: after the conversation's first call, each request carries only its new messages. Because a thread caches nothing and the model still reads the whole conversation, the thread is measured on top of caching and does not replace it.